**I can't find `resumption` on the Messages call I normally use in the Claude SDK. Also, will the tool runner push through long turns by itself?**

The Claude SDK accepts `resumption` in its beta Messages methods, so call those. Resumable Messages is a beta feature, with the header `resumption-2026-10-08`.

What the tool runner does depends on whether automatic resuming is in use. Without it, a tool runner stops when the turn hits `max_tokens` or the server timeout, and continuing the turn is up to you. With automatic resuming, both the tool runner and the thread helper resume a turn for you. Even then a turn can come back unfinished, when it reaches your limit or has no token.